**Is there anything in the Claude marketplace for digging through customer feedback?**

Yes. Unwrap is a plugin listed in the Claude marketplace for that purpose, and its listing sums it up in one line: "Search and analyze customer feedback." The page is at claude.com/marketplace/plugins/unwrap, and it carries an "Add to Claude" link, so you add the plugin to Claude from the listing itself. The longer description opens with nearly the same words, "Search and analyze your customer feedback with Unwrap," and is followed by a list of the tools that the plugin provides, such as `query_feedback_data` and `sample_feedback_entries`.